**Delete Bundle Domain (Claude Tag)**

Delete Bundle Domain is a beta organization endpoint of the Claude API that removes a Claude Tag Bundle Domain, an entry by which a Bundle allows or blocks requests to hosts. Once the entry is deleted, the requests that it allowed or blocked are decided by whatever else covers them.

```
DELETE /v1/organizations/claude_tag/bundles/{bundle_id}/domains/{domain_id}
```